"Clear but concise" describes how to shorten a Claude prompt for speed without damaging it. Unnecessary details and redundant information come out, while the intent of the request stays plainly stated. The caution behind the word "clear" is that Claude lacks context on the developer's use case. If the instructions become unclear, it might not make the inferences the developer intended.